**`--cli` with the MCP Inspector Docker image**

Passing `--cli` to the MCP Inspector's container image runs the Inspector's command-line mode instead of the default `--web` mode. This command calls the `tools/list` method on a Model Context Protocol server:

```bash
docker run --rm ghcr.io/modelcontextprotocol/inspector --cli <target> --method tools/list
```

Here `<target>` is an ad-hoc target, and it takes one of two forms. It can be a positional stdio command, meaning a process that the Inspector spawns, or it can be `--server-url <url> --transport http` for an HTTP server.